The `anthropic-beta` header is how a request opts in to the Claude API's Get Google-Managed Data Controls endpoint, which reads a user profile's keys and buckets for Claude on Google Cloud's Agent Platform. The endpoint is in beta, so the header must contain `google-managed-data-controls-2026-09-01`. Two other headers, `anthropic-version` and `anthropic-workspace-id`, are accepted as optional strings.

```http
GET /v1/user_profiles/{user_profile_id}/providers/google/data_controls
anthropic-beta: google-managed-data-controls-2026-09-01
```